Autodesk Fusion is declared in the `.mcp.json` of Anthropic's Claude for Manufacturing plugin, so its address is already set, but it needs one action before it connects. In the Fusion desktop app, the user goes to Preferences → General → API and enables Fusion MCP Server. The server runs locally on the user's machine and needs Fusion open with a document. If the port was changed from 27182, `FUSION_MCP_PORT` must be set.